**`require_host_approval` in merchant-mcp-server**

`require_host_approval` is set to `False` by `default_config` in merchant-mcp-server, part of Anthropic's anthropics/commerce-agents repository. The reason is that on the Managed Agents path the approval is the platform's `always_ask` prompt on `apply_change`, the live-write tool. A custom config passed to `build_server` is used as given, so it must carry the same setting. If it does not, every apply is held, and the server prints a notice at startup.

```python
require_host_approval=False
```